# Pull request feedback: indexing Claude Tag messages in Python

The function below prepares messages from the Compliance API's remote session transcript endpoint (Claude Enterprise only) for a search index.

```python
import re

TAGS = re.compile(r"<(system-note|session-context)\b.*?</\1[^>]*>", re.S)

def index_message(msg):
    text = "".join(b["text"] for b in msg["content"] if b["type"] == "text")
    author = "human" if msg["role"] == "user" else "claude"
    redacted = "<system-note></system-note>" in text
    return author, TAGS.sub("", text), redacted
```

**Stripping tagged text hides content.** In Claude Tag, Anthropic places some text for Claude between `<system-note>` and `<session-context>` tags, but a person can type the same tags. Anything a user wraps in them would vanish from the index. Index the full text.

**`redacted` is a guess.** The transcript can omit text between tags that Anthropic added and keep the tags, and no field records when that happens. An empty pair does not prove an omission, and a partial omission leaves a pair that is not empty.

**`role` does not identify a human.** Messages from other Claude sessions and other bots' Slack posts can reach a session outside a person's turn. Most of them come back as `user` messages with a `delivery` object that states how each arrived and, where recorded, who sent it.

**A missing `delivery` object proves nothing either.** Posts that an app makes through a person's Slack account can appear as `user` messages without one, and so can Claude's answers from that person's own session.

The revision records what the API returned and infers nothing:

```python
def index_message(msg):
    text = "".join(b["text"] for b in msg["content"] if b["type"] == "text")
    return msg["role"], text, msg.get("delivery")
```